"Safe by design" is WeInc's own phrase for a domain-pointing tool that makes no purchases in the chat and will not accept certain targets. The refused targets are fake sign-in pages, non-https addresses, downloads and shortened links. WeInc applies the phrase to its Claude marketplace plugin, Domain for Anything by WeInc, which points a domain the user owns at a page they already use.